On her first week at a logistics company, Esther clones the main repository and tries to work out which outside services the team relies on, so that she can connect Claude Code to the right ones. She finds where the code is hosted, some ticket references, and two families of scoped packages.

The claude-automation-recommender skill, part of the claude-code-setup plugin, has quick-reference detection patterns for these clues. Each suggests an MCP (Model Context Protocol) server, a connection between Claude and an external tool or service. A GitHub remote suggests GitHub MCP. `.linear` or Linear references suggest Linear MCP. Packages matching `@aws-sdk/*` suggest AWS MCP, and those matching `@sentry/*` suggest Sentry MCP.

Esther can also have Claude scan the codebase by asking:

```
"help me set up Claude Code"
```

The skill is read-only and recommends the top 1-2 MCP servers.